**Which options exist for getting events out of a Managed Agents session when all I have is an HTTP client?**

There are two: stream them or poll for them. Streaming uses server-sent events (SSE) on the `/events/stream` path, opened with `curl -N`. Polling is an ordinary GET on `/events`. Claude Managed Agents is in beta, so both requests include the `managed-agents-2026-04-01` header.

```bash
HEADERS=(
  -H "Content-Type: application/json"
  -H "x-api-key: $ANTHROPIC_API_KEY"
  -H "anthropic-version: 2026-10-21"
  -H "anthropic-beta: managed-agents-2026-04-01"
)

# Stream
curl -N https://api.anthropic.com/v1/sessions/$SESSION_ID/events/stream "${HEADERS[@]}"

# Poll
curl https://api.anthropic.com/v1/sessions/$SESSION_ID/events "${HEADERS[@]}"
```

The stream delivers `event:` and `data:` lines, such as `event: agent.message`. Polled results are paginated, and you ask for a further page with a `page` query parameter, for example `?page=page_abc123`.